A research lead reviewing a market summary wants to know whether a person or an AI produced it and how the conclusions were reached. In Asana, that information is visible on the task. When a task is assigned to an AI teammate, Asana's name for its agents, everyone can see that an agent is doing the work and what it does. The agent posts its activity, including its research plan and the steps it took. Anyone with access to the task can read that record, comment on it, and steer the agent toward the result they want. Anthropic's September 29, 2026 article compares this to the way agents in Slack post transparently in channels.